Stopping an open browser session to ask "What's the candidate's email address?" upsets the automation state and leaves the user confused. To prevent that, two fields must be in hand before the DocuSign flow in Chrome (Phase 6) starts: the candidate's full name and email address. When the user picked DocuSign delivery in Phase 1, Claude is instructed to gather both then or as Phase 5 ends. The rule and its reasoning appear in gotchas.md, a reference file of the job-post-builder skill in Anthropic's small-business plugin.